**A conversation between two engineers about an Amazon Bedrock error**

**Priya:** Our retry on Amazon Bedrock failed with `fallback_credit_token: does not belong to this account`. What was the token supposed to do for us?

**Tomas:** It comes from fallback credit, the beta behind the `fallback-credit-2026-07-01` header. A Claude model refuses, we try another model, and redeeming the token on that retry saves us from being charged to cache the same conversation again.

**Priya:** I searched our handler for that wording and found only `does not belong to this organization`.

**Tomas:** Those are one error. Amazon Bedrock and Claude Models on Google Cloud (Google managed) end the message with `this account`. On both, the token is bound to your caller identity, and workspaces don't exist. It's still a 400 `invalid_request_error`.

**Priya:** The retry job signs in with its own credentials.

**Tomas:** That explains it. Send the retry with the credentials that the refused request used. Where workspaces do exist, a parallel rule applies: `does not belong to this workspace` goes away once the retry comes from the workspace that received the refusal.

**Priya:** Could I avoid the problem by sending the retry to the Claude API?

**Tomas:** Not while it carries a token from Bedrock. You'd get `fallback_credit_token: was issued on a different platform`. That error leaves two choices. Retry on the platform that issued the token, which is Bedrock here, or remove the token from the request.

**Priya:** Then the job stays on Bedrock and uses the original credentials.